Seeing Claude raise one kind of finding again and again on GitHub pull requests is a sign that the repository needs a rule about it. Replying to a comment handles an individual finding, while a recurring type is addressed by asking a maintainer to write a rule. For Claude's managed Code Review service, the maintainer adds that rule to the `REVIEW.md` file.